# Moving from the classic renderer to fullscreen in Claude Code: replacing old habits

Claude Code's fullscreen rendering, a research preview, holds the conversation in the terminal's alternate screen buffer instead of its scrollback, and it takes over mouse events. Three terminal habits need replacements.

**If you searched with `Cmd+f` or tmux search,** press `Ctrl+o` to open transcript mode. From there, `/` searches the conversation, and `[` writes it to the terminal's scrollback.

**If you selected text with the terminal's own click-and-drag,** use Claude Code's in-app selection. Dragging still works anywhere in the conversation. A double-click grabs a word, file path, or URL, and a triple-click grabs the line. You can also click a starting point and `Shift`-click the end. Where a terminal doesn't support that `Shift`-click, double-click a word, extend with `Shift` and the arrow keys, and copy with `Ctrl+C`. The mouse wheel scrolls the conversation.

**If you opened URLs with `Cmd`-click,** keep doing so on macOS and use `Ctrl`-click on Linux and Windows. The gesture opens file paths too:

- When Claude Code handles the click, a path in tool output opens the file manager with the file selected. On Linux and WSL this requires a file manager offering the `org.freedesktop.FileManager1` D-Bus interface; otherwise nothing opens.
- On macOS in Ghostty or Warp, a `Cmd`-clicked path opens beside the conversation when Claude Code can display it there.
- In the VS Code integrated terminal and similar xterm.js-based terminals, the terminal's own link handler takes the click, using the same gesture.

**If mouse capture gets in your way,** you can disable it without leaving fullscreen, and the flicker-free rendering remains.